Twenty minutes before presenting a budget to his board, the director of a small nonprofit notices that his hands are unsteady. He knows how he feels but has no track title or teacher's name in mind. The Insight Timer listing in the Claude marketplace names this exact case. It says users can ask for help with needs such as winding down before bed, calming pre-meeting nerves, or finding a Yoga Nidra session for tonight, and that Claude "will surface the right tracks, teachers, or talks." The starting point is the need, stated in ordinary words. With Insight Timer added to Claude, he can say that he wants to calm his nerves before a meeting, look over what Claude brings up from Insight Timer's library of meditation and breathwork, and play his choice in Insight Timer.